Samuel writes TypeScript for a recruiting agency and wants recruiters to choose a person from an interactive list in chat. He asks which imports and calls connect the data to the page.

Anthropic's `build-mcp-app` skill shows the pattern for an MCP app, an MCP server with interactive widgets. `McpServer` comes from the SDK and three helpers come from the ext-apps package. `registerAppTool` registers the tool that returns data, and `registerAppResource` registers the resource whose callback returns `contents` with `uri`, `mimeType` and the HTML as `text`. Samuel supplies `db` and `pickerHtml`.

```typescript
import { McpServer } from "@modelcontextprotocol/sdk/server/mcp.js";
import { registerAppTool, registerAppResource, RESOURCE_MIME_TYPE }
  from "@modelcontextprotocol/ext-apps/server";
import { z } from "zod";

const server = new McpServer({ name: "contacts", version: "1.0.0" });

registerAppTool(server, "pick_contact", {
  description: "Open an interactive contact picker",
  annotations: { title: "Pick Contact", readOnlyHint: true },
  inputSchema: { filter: z.string().optional() },
  _meta: { ui: { resourceUri: "ui://widgets/contact-picker.html" } },
}, async ({ filter }) => {
  const contacts = await db.contacts.search(filter);
  return { content: [{ type: "text", text: JSON.stringify(contacts) }] };
});

registerAppResource(
  server,
  "Contact Picker",
  "ui://widgets/contact-picker.html",
  {},
  async () => ({
    contents: [{
      uri: "ui://widgets/contact-picker.html",
      mimeType: RESOURCE_MIME_TYPE,
      text: pickerHtml,
    }],
  }),
);
```